**Checklist for reviewing a Claude Security `patches.json` before rendering**

The Claude Security plugin for Claude Code records each fix outcome as a unit in `patches.json`, which the script `patch_artifacts.py` validates and renders. These checks cover the easily missed fields.

- [ ] **Test coverage is stated.** Every `patch_written` unit has `untested` as true or false. It is `true` when nothing in the project's own test suite exercises the patched code, even if the verifier ran an ad-hoc harness of its own.
- [ ] **Attempt counts are right.** A dispatched generator means 1 and a trip through the revision round means 2. Zero is reserved for a declined unit whose workspace could not be opened. The field is ignored on `skipped_stale` units. The script rejects a count that is missing on a written or declined unit, is not a whole number, or is 0 on a written unit.
- [ ] **Units without a patch explain why.** `declined` and `skipped_stale` units have a `decline_reason` written as a readable sentence, and a declined unit with no reason is refused. A declined unit may add `recommendation`, the report's original fix recommendation, so the user keeps it.
- [ ] **Header text is single-line.** `title`, `summary`, `tests_run` and each `evidence` land in the patch's `#` comment header, and each attack path's `text` is one note bullet. Embedded line breaks turn into spaces, so long explanations belong in the markdown note fields.
- [ ] **Identifiers and kinds are valid.** A malformed id, an unknown status, an id that `--prepare` did not lay out in `findings/`, or an attack path with an unknown kind or no text stops the script with exit 1.
- [ ] **Diffs exist.** Each required `F<n>.diff` is present and has a `diff --git` section.